Before filing a ticket with IT, a developer at a climbing-gym chain wants to word the request so that one round trip is enough. The membership server will reach Claude through an MCP tunnel in Claude Enterprise, and the tunnel's inspected connections must trust the company's TLS-intercepting forward proxy.

The request has three parts. She needs the network team's copy of the forward proxy's root certificate authority (CA) certificate, in PEM format. The file must hold no private key. It must also hold no other CA, so a combined bundle of the company's CAs won't do.

Once it arrives, she creates an empty directory and saves the certificate there as `forward-proxy-ca.crt`. The Dockerfile goes in that same directory and refers to the file by name:

```dockerfile
COPY --chmod=644 forward-proxy-ca.crt /etc/ssl/certs/forward-proxy-ca.crt
```